"It broke around 3 p.m." is all that a school-timetabling startup can say about a failed agent call. Its wrapper keeps the error message, throws away the rest of the response, and leaves the developer drafting a bug report from a timestamp and a screenshot.

The discarded part holds the most useful detail. Error bodies from Claude Managed Agents (beta) endpoints contain a `request_id`, a value that begins with `req_`, next to `type` and `error`:

```json
{
  "type": "error",
  "error": {
    "type": "api_error",
    "message": "Description of what went wrong"
  },
  "request_id": "req_011CRv1W3XQ8XpFikNYG7RnE"
}
```

With that value, Anthropic can trace the request end-to-end, which is why it belongs in any issue reported to Anthropic. The fix in the wrapper is small: write `request_id` to the log on each failure, then paste it into the report.